Trust in the servers your members add is the precondition for allowing skills from MCP servers in Claude Code. These skills are not scanned by Anthropic and may carry instructions or code, including prompt injection, that lead Claude to unintended actions. Eligible Team and Enterprise organizations can allow them, except on servers locked out with `strictPluginOnlyCustomization`. Cloud provider deployments can allow them from Claude Code v2.1.347, after reviewing the endpoint and compliance checks. The managed value for non-connector servers is shown below; on other plans it changes nothing compared with leaving the key unset.

```json
{ "disableDirectMcpSkills": false }
```